A consultant taking over a university's Zoom Contact Center setup wants a read-only script that inventories the routing configuration on both the staff side and the customer side. He expects to need a separate permission for each side.

One is enough. The classic OAuth scope reference in the Zoom plugin for Claude (`classic-scopes.md`, in the `anthropics/knowledge-work-plugins` repository) lists `contact_center_routing_profile:read:admin` with the description "View routing profile information." It covers both kinds of routing profile, agent and consumer. The four associated APIs are Get an agent routing profile, List agent routing profiles, Get a consumer routing profile and List consumer routing profiles. His script can request this single scope, call the two List APIs to collect the profiles, and then call the matching Get API for any profile he wants to inspect.